One engineer may switch on the Compliance API while another only reads its Activity Feed, and on Claude Platform on AWS those two jobs call for different IAM permissions. Whoever enables the Compliance API needs `aws-external-anthropic:UpdateComplianceSettings` with `Resource: "*"`, which comes with the `AnthropicFullAccess` policy. Whoever fetches the feed, for example to look for Access Transparency records of Anthropic personnel viewing the organization's data, needs `aws-external-anthropic:ListComplianceActivities`.